**Q: Do I have to watch a Managed Agent run to know when it finishes?**

No. Claude Managed Agents has webhooks, one of four features that Anthropic introduced at Code w/ Claude SF 2026. Anthropic described them together with outcomes, the feature where you define a rubric for good output and a separate grader sends the agent back to revise until it meets the bar. Once you have defined an outcome, you can let the agent run and get notified by a webhook when it is done. Anthropic's May 12, 2026 recap said webhooks were available to all developers.